Tomás wrote a kitchen-rota helper for his restaurant group. It re-enables the "Send" button the first time anything in the stream reports that it has stopped, so managers can type again before the rota itself has appeared.

He is mixing up two end signals in the Claude API message stream. A `content_block_stop` event closes only the current content block, which may be thinking, redacted thinking or text. A `message_stop` event closes the whole message. With extended thinking on Claude Sonnet 5.5, where Claude can reason in a thinking block before answering, the first `content_block_stop` may be just the end of the reasoning. His loop in the Anthropic Python SDK should treat them separately:

```python
for event in stream:  # stream from client.messages.stream(...)
    if event.type == "content_block_stop":
        print("One block finished")
    elif event.type == "message_stop":
        print("Message complete")
```

The button belongs in the `message_stop` branch.